The Windmill HR connector for Claude handles three parts of performance reviews in Windmill. It tracks review cycles, it shows which people have finished and which still need a nudge, and it pulls in full context while a review is being drafted. That context consists of feedback, AI recaps (Windmill's weekly AI-generated summaries of an employee's work) and notes from 1:1 meetings.